**Pre-launch checklist: is every tool in your Claude API agent backed by something?**

Before shipping an agent that uses Anthropic-provided tools, go down its tool list and confirm who executes each entry. The *harness* below means your own code that receives Claude's tool calls and handles them.

1. **Sort the tools by side.** A client-side tool is executed by your harness. A server-side tool runs entirely on Anthropic infrastructure.

2. **For server-side tools, check the declaration only.** Code execution and web search / fetch need to be declared in `tools`. Claude handles the rest, so there is no handler of yours to test.

3. **For client-side tools, check that a handler exists.** Anthropic defines the tool's name, its schema and the pattern in which Claude uses it, so you have no tool design to do. Execution is still your job on every call. Anthropic publishes reference implementations to start from.

4. **Bash: run one command end to end.** Claude emits a shell command and your harness runs it. Confirm that the command really executed in your environment.

5. **Text editor: exercise all three actions.** Claude views, creates and edits files through your implementation, so test each of them. Bash and text editor each have a reference implementation from Anthropic.

6. **Memory: find the storage.** This client-side tool is for context that must carry over between sessions. Claude reads and writes files under `/memories`, and the backend that holds those files is one you implement; no hosted store comes with the tool. Have the agent write a note in one session, start a second session, and confirm that the note can be read.